Someone who wants to run data rooms and document workflows through natural-language requests, and also to analyze engagement and act on it, can do this in Claude by connecting Dropbox DocSend. The Claude marketplace listing that makes this connection is named DocSend. Its described uses cover M&A and due diligence, fundraising, sales, and financial services.